Resumable Messages (beta) can be combined with prompt caching on the Claude API. In that setup, the complete blocks up to a cache breakpoint are counted as cache writes or as cache reads. Timing matters when the cache is a 5-minute one: it can expire while a long response is being generated. If it does, the resuming request, which is the one that continues the turn, writes the prompt to the cache again.